**Can a subagent or background task end a Claude Code session?**

Neither subagents nor background tasks sharing the main conversation's tool list can close a Claude Code session with the tool built for that purpose, though the reasons differ. A subagent doesn't receive the tool at all. Such a background task has it among its tools, yet invoking it there has no ending effect. The tool in question is `EndConversation`.